Amara keeps a folder of saved web pages about the Claude API so that her coding agent has something to read while it extends a community-garden plot manager. The copies are months old, and refreshing them by hand is a chore she keeps postponing.

The recommended way to fetch current platform.claude.com docs is the Claude Platform docs MCP server, which supplies documentation tools to an agent's session. When its tools `search_docs` and `get_doc` are available, those are the ones to use. The server offers two further tools, `get_navigation` and `get_api_endpoint`.

Amara tells her agent to stop reading the folder and to call `search_docs` and `get_doc` whenever they are present. They count only if their server's name contains `claude-platform`. If the tools are absent or a call fails, the agent uses a web fetch tool or `curl` instead.